Picking a substitute is only half the work once Claude has refused a request. After confirming that the chosen model is among those able to take over, the developer still has to find out what in the Claude API request should be changed for the handoff. These two questions, which models qualify and which edits the request needs, are what Claude Platform documents under the heading of fallback models.